**Q: I'm new to federated auth. Once my Azure app is set up for Workload Identity Federation, what happens when it calls Claude, and must I write the renewal logic myself?**

Three things happen at runtime. The workload fetches its Microsoft Entra token, exchanges it at `POST /v1/oauth/token` for an Anthropic access token, and uses that access token to call the Claude API.

You don't write the exchange or the renewal when you use an Anthropic SDK. Supply the SDK's identity token option, such as `identity_token_provider` in Python, and the SDK handles the exchange and the refresh loop. Where that option takes a token provider, for example a Python function that returns the Entra token, the SDK calls the provider again for each refresh.